A news broadcaster's developer is building a report that lists Claude's configuration for each Slack channel and workspace, with a column saying where every value was set. He had planned to track origins in his own database.

The Claude Tag API already returns them. It is a beta for Claude Enterprise organizations and manages Claude Tag, which is Claude working as a teammate in Slack. Channel and workspace objects both include a `settings` object with six fields: `enabled`, `instructions`, `model`, `environment_id`, `guest_policy` and `reply_mode`. A `sources` object repeats those field names and identifies the level each stored value comes from. For a channel that stores only instructions:

```json
"sources": {
  "enabled": null,
  "instructions": [
    {
      "type": "slack_channel",
      "slack_channel_id": "slch_011CZkZmRt4vNq8sHbYw2KdX"
    }
  ],
  "model": null,
  "environment_id": null,
  "guest_policy": null,
  "reply_mode": null
}
```

His report can take values from `settings` and origins from `sources`.